Before screen-sharing with a client, Idris likes to switch off the decorative background that his `night-sky` mod draws in the Desktop app's Code tab. His `/plain` command does that silently, and he was about to hard-code a confirmation message.

He doesn't need to write one. In a Claude Code mod, `$.theme.clear()` (v2.1.319 or later) resolves with a `reason`, and the command's `command.run` hook can return it as text:

```javascript
on('command.run', { command: 'plain' }, async ($) => {
  const cleared = await $.theme.clear()
  return { text: cleared.reason }
})
```

The transcript prints that text after the mod's name, so Idris sees `night-sky: the theme is cleared`. Since `$.theme.clear()` removes the session's theme whichever mod set it, a command the user runs is the right place for the call.